**Auto memory location in the Agent SDK's `claude_code` preset**

The auto memory location is a directory path that the `claude_code` preset, the Claude Code CLI's system prompt, writes into the system prompt of a Claude Agent SDK session. Its default is an absolute path under `~/.claude/projects/`, named for the path where the repository sits on disk. Because of that naming, the value varies from one user to another, from one machine to another, and between separate checkouts of a repository.